Fable and Mythos models account for seven of the models supported for Agent Skills through the Claude API. The Fable entries are `claude-fable-5-2`, `claude-fable-5-1`, and `claude-fable-5`. The Mythos entries are `claude-mythos-5-2`, `claude-mythos-5-1`, `claude-mythos-5`, and `claude-mythos-preview`. Agent Skills are folders of instructions, scripts, and resources that a Messages API request loads through the code execution tool.